Running enterprise marketing jobs with AI agents involves more than the model. Jobs are split into subtasks and sent to the best model by an orchestration engine, while each customer's brand and workflow context is kept in a knowledge graph. Enterprise marketing systems are served by integration connectors and skills, and all outputs pass through governance layers. These components are part of the execution harness that Gradial built and into which it integrates Claude.